**A note to a new teammate: three questions before you optimize our Claude API agent**

You asked where to begin on the spend ticket. We measure cost per completed task, not per token, and these questions follow from that.

*How deep are the loops?* Context editing, compaction, client-side pruning and subagents are together called agent-loop hygiene: they stop long loops from compounding in cost. Add them only if the cost profile shows deep loops with bulky results piling up. Our order-status bot finishes in a few turns. Loops that short never trigger these mechanisms, so building them there is pure overhead.

*Does the eval agree that the smaller prompt helped?* It is tempting to move reference text out of the prefix and count the tokens removed. The model may then use additional turns to discover the same material. Anthropic's cookbook tried it: with the manual behind a tool, cost equaled that of the explicit-breakpoint caching setup while accuracy fell. Run the eval on each such change.

*Who is mid-conversation when you deploy?* Input trimming edits `system` or `tools`. A conversation in flight pays with a restarted prompt cache. On models that run the preserved-thinking check, which compares the conversation as sent, its history also ends up holding invalid thinking blocks. Apply the change to new conversations only where the harness can. Where it cannot, state those costs in your report.

One form of deferral stays valid: declare the tools up front and mark the rarely used ones with `defer_loading`, so that tool search loads their definitions only when needed. This pays once schemas run past roughly 10K tokens; below that, the search step is overhead.